**What a successful delete response does and does not promise**

Hana is a QA engineer testing a cleanup script that removes old pages made with Claude. Her test plan assumes that everything has vanished the moment the call returns successfully, and a reviewer has questioned that assumption.

The reviewer is right. The script uses Delete Code Artifact in Anthropic's Compliance API, where an Artifact is a page, site or document from a Claude product:

```
DELETE /v1/compliance/apps/code/artifacts/{artifact_id}
```

A 200 response means that the deletion is initiated and the Artifact is claimed. Removal of the content completes asynchronously, so it may not be finished when the response arrives. Hana should have the script record a 200 as "deletion started" and drop the assertion that the content is already gone at that instant. The delay is no chance to reverse course: the deletion covers all versions, is permanent and cannot be undone.